**I'm new here and I've written a state migration for the Anthropic Terraform provider. What do I need to include in the pull request so reviewers accept it?**

REVIEW.md in anthropics/terraform-provider-anthropic asks for proof and for user guidance. You need a checked-in test that runs the migration on state as the base branch writes it. The pull request must also show, either by a test or by Terraform runs that it describes, that such state reaches an empty plan once the configuration is updated, and that a destroy works. Finally, say what is left for the user to do, such as an edit to their configuration or a `moved` block, in words that can go into the release notes. A condition that isn't shown turns the change into a blocking break.